Getting a key for a security audit in Claude Enterprise starts with the primary owner, because nobody else can create an Enterprise Admin API key carrying the audit scope. The organization chosen at creation matters too, as a newly created key reaches that organization alone and not the other linked organizations under the same parent. Both rules concern the scope named `read:org_audit`.